`NobodyHardDeletesSlabVersions` has to be taken out of the bucket policy before the owner can empty a customer-held Enterprise Frontier Safeguards (EFS) S3 bucket, since it blocks permanent deletion of versions under `slab/` and `safeguards-data/slab/`. Deleting the CloudFormation stack leaves the statement in place, because the policy resource in Anthropic's template is retained:

```yaml
RetentionBucketPolicy:
  Type: AWS::S3::BucketPolicy
  DeletionPolicy: RetainExceptOnCreate
  UpdateReplacePolicy: Retain
```

The bucket policy is otherwise not meant to be edited after deployment.